The environment's network access setting is the fallback for Claude Tag requests that match no domain entry (a Bundle's allow or block rule) and no Bundle credential in an Anthropic-hosted environment. Such a request goes through only if that setting allows it. One group of hosts never reaches the fallback: when an allow entry at any precedence level limits a host to some methods or paths, an unmatched request to that host is refused. An allow entry for `*`, or one limited only by port, does not have this effect. The Claude Tag API is in beta for Claude Enterprise organizations only.